Working out triggers, delays and exits in Wix Automations, or doing QA for duplicate flows, calls for a particular skill in a Claude plugin for Wix Stores. That skill plans win-back, post-purchase, abandoned-cart recovery and welcome flows, all permission-based and linked to a storefront URL. It is found in WiX Stores Sales & CRO - Automations.app under the name `wix-stores-email-automations`.